`user.email` is a telemetry attribute that Claude Code includes in its OpenTelemetry export when it is authenticated via OAuth. The value goes only to the OTel (OpenTelemetry) endpoint that you configure and is never sent to Anthropic. If having the address in telemetry is a concern for your organization, work with your telemetry backend to filter or redact the field.